**Decision guide: when to implement Zoom RTMS by hand, and what to carry over**

RTMS is Zoom's WebSocket protocol for receiving media data such as audio and transcripts. The Zoom plugin for Claude, in the partner-built folder of the anthropics/knowledge-work-plugins repository, includes in its RTMS skill a manual WebSocket example that implements the whole protocol without the SDK.

*Is the manual route intended for you?* The example names three cases: your language has no SDK support, you have custom protocol requirements, or you want to learn the underlying protocol.

*Which key does each hash use?* Two hex HMAC-SHA256 digests appear, and their keys differ.

- For the handshake signature, the key is the client secret and the message is `${clientId},${idValue},${streamId}`. One method serves both the signaling (control) handshake and the media (data) handshake.
- For Zoom's `endpoint.url_validation` webhook challenge, the key is the secret token and the message is `payload.plainToken`. The JSON reply contains `plainToken` and the digest as `encryptedToken`.

*Which ID goes into the signature?* Use `meeting_uuid` when the stream comes from a meeting or webinar and `session_id` when it comes from Video SDK:

```javascript
const idValue = payload.meeting_uuid || payload.session_id;
```

*Does incoming content need decoding?* That depends on the `msg_type` of the media WebSocket message. Types 14 (audio), 15 (video) and 16 (screen share) are decoded from base64 in the example, as in `Buffer.from(msg.content, 'base64')`. Types 17 (transcript) and 18 (chat) skip that step, and their `content` is used as text together with `user_name`.